"Prefer effort to wording" is a best practice for adaptive thinking on Claude Platform, the mode in which Claude sets its own reasoning depth per request. Effort is the setting, from `low` to `max`, that changes how often and how deeply Claude thinks, and its levels are calibrated. Prompts respond to the exact words used, which makes them the weaker choice as a first step. A phrasing that has no effect on thinking should be replaced with a more direct one.